**Q: Our managed MCP allowlist for Claude Code uses `${VAR}` placeholders. I assumed they get their values from the env defined in a settings file. Is that right?**

It was right before Claude Code 2.1.219. That release, dated July 24, 2026, changed where `${VAR}` entries in the managed MCP allowlist and denylist are resolved from. They moved to two sources, the startup environment and the managed-settings env, in place of settings-file env. If one of your placeholders depends on a variable defined only in settings-file env, define that variable in the environment Claude Code starts with or in the managed-settings env. The change applied to the denylist as well as the allowlist.